WebFetch, the Claude Code tool that fetches web pages, does not usually pass the raw page to Claude. For most fetches, a separate model call reads the page, and Claude receives that call's answer. These web page summaries are one of the safeguards against prompt injection, an attack that inserts malicious text to override or manipulate an AI assistant's instructions.